Developers who want to generate a Zoom API client, or plug Zoom's API into their tooling, can find OpenAPI specifications published by Zoom for that purpose. Neither official file is maintained any longer: the v2 spec and the v1 spec each carry a deprecated status. This warning comes from `openapi.md`, the OpenAPI reference inside the rest-api skill of the partner-built Zoom plugin for Claude, kept in the anthropics/knowledge-work-plugins repository on GitHub.